Three styles are listed for buttons on a Zoom chatbot message card: Primary, Danger and Default. A build-notification example in the `build-zoom-team-chat-app` skill of the Zoom plugin uses two of them, giving a "View Logs" button the Primary style and a "Dismiss" button the Default style. The card component that contains these buttons is called `actions`.

```javascript
{ text: 'View Logs', value: 'view_logs', style: 'Primary' }
{ text: 'Dismiss', value: 'dismiss', style: 'Default' }
```